Investment Banking is a plugin listed in the Claude marketplace at claude.com/marketplace/plugins/investment-banking. Its listing describes it as a set of investment banking productivity tools and names four areas that those tools cover: client and market insights, deck creation, financial analysis, and transaction management. The marketplace page offers an "Add to Claude" link for the plugin.